**Same bucket in both fields**

For a Claude Platform workspace's Transcripts and Safety Cases to reach your cloud account, two fields should name an identical bucket. Mismatched choices can save without complaint and still leave the bucket without those files, so a clean save proves nothing about delivery. The fields are **Sealed Safety Data storage** and **Safety Case and Transcript storage**, and both are on the workspace's Data retention page in the Claude Console (platform.claude.com/data-controls/retention). They belong to Enterprise Frontier Safeguards (EFS), a beta.